**First things to inspect in a stuck response file**

*Q: Safety Case won't close, and it's been over a day. We're on Google Cloud Storage. Where do I start?*

Start with the location. In Enterprise Frontier Safeguards (beta), the response file that reports your findings on a Safety Case has a different path for each storage provider:

```
Amazon S3:             review-responses/<case_id>.json
Google Cloud Storage:  <organization ID>/review-responses/<case_id>.json
```

The ID in the file name must match the file's `case_id` field, and it must be the Safety Case's `id`, which starts with `rvc_`. Next, inspect the format: plain JSON, at most 256 kB, no byte order mark, and no key twice. Other rules cover the required fields, policy categories, verdicts, and use of your bucket's default encryption. Fix whatever fails and replace the file, since Anthropic won't report the error.